`skills/prospect-intake/templates/what-to-expect-template.md` is a Markdown template belonging to the prospect-intake skill in Claude for Financial Advisors, Anthropic's plugin of ready-to-run advisor workflows for Claude Cowork. It lives in the GitHub repository anthropics/claude-for-financial-advisors. The document it describes carries the title "What to Expect — [Prospect Name]", and the line beneath the title records the date prepared and the advisor's name:

```markdown
# What to Expect — [Prospect Name]
**Prepared:** [date] · **Advisor:** [name]
```

The bracketed items are placeholders to be filled in.